Adaptive thinking is the way Claude reasons on Claude Platform. On every request, Claude determines two things for itself: whether to think before answering, and how long to spend on it. The developer supplies no token budget for that reasoning. As a result, a difficult request receives the reasoning it requires while a routine one comes back quickly. The feature is a good match for traffic that blends hard and routine requests, and for agent work in which the amount of reasoning needed shifts from one step to the next.